Coding agents have sped up development at a wholesale distributor, and the operations director is uneasy. Her ordering system is the one the business runs on, and she wants to know whether faster releases must mean more broken orders.

The listing for the mabl plugin in the Claude marketplace speaks to that trade-off. The plugin is the MCP server for mabl, a test automation harness. The listing claims that the server "lets teams move at the speed of agentic development without giving up the quality, compliance, and control that business-critical applications require." Agentic development here refers to building software with coding agents.

This is the listing's claim. It rests on what the listing says the server enables: users and their coding agents author, coordinate, execute, and maintain automated end-to-end test suites, analyze failures, and generate custom reporting, with all evidence retained for auditability.